**Review notes on a colleague's chat with Claude**

A researcher taking the Claude Academy course AI Fluency for Scientists (beta) shared a chat about five experiments to try with AI, which are kept in a file. These notes compare the chat with lesson 15, "Treat the first output as a draft" (5 minutes).

**Note 1: the first reply was nearly accepted as final.** The lesson counts iteration among the key AI fluency skills. Regard the initial output as a draft and respond to it the way you would respond to a coworker's draft.

**Note 2: the changes to other experiments are expected.** You criticized one experiment, asked for improvements to all five, and were surprised that several were revised. The lesson describes this outcome: Claude probably generalized your comment so that it could be applied to the rest.

**Note 3: all the feedback came from your own field.** Add an outside lens by asking Claude to assess the work as an expert in an area unfamiliar to you, for example with a prompt that opens "If you were a world-class expert in behavior change". You then sort the recommendations yourself and keep the ones you accept.

**Note 4: the update was requested before any review.** Ask to see the changes first:

```
Let's actually change these experiments based on the most useful insights from this conversation. Recommend specific changes to the experiments based on that approach. Show me a table: the old experiment, the new experiment, and why you would change it.
```

Read the table, and tell Claude to update the file only once you agree with what it proposes.